**I set `sshHostAllowlist` for Claude Desktop. How could a user still end up on a host that I never listed?**

There are several ways, and these three are examples. First, the Claude Code CLI and the IDE extensions don't read the key at all. Second, inside a session, the key doesn't restrict `ssh` commands that Claude runs through the Bash tool. Third, when you allow a name, you also allow whatever the `ProxyCommand` setting connects to in the `Host` entry for that name in a user's SSH config.

The managed settings key controls which hosts Claude Desktop connects to, not network egress, so a hard boundary needs your network or zero-trust controls as well. This applies to users signed in to Desktop with a Claude account.